**Keeping Claude Desktop extensions out of the terminal**

An administrator may want skills, plugins, and remote managed MCP servers from Claude Desktop on third-party (3P) to stay out of Claude Code terminal sessions, where they can load with Claude Desktop 20.24353.0 or later and Claude Code 2.1.359 or later. The fix goes in Claude Code managed settings. Note that the values differ: `syncClaudeAiSkills` is set to `false`, `syncClaudeAiPlugins` is set to `false`, and `disableClaudeAiConnectors` is set to `true`.